**What state am I left in after `user.interrupt` on a running Claude Managed Agents outcome?**

Normally the outcome, your rubric-graded goal, is paused and marked `result: "interrupted"`, and the session goes `idle`. From there it can take a new `user.define_outcome` or an ordinary conversational turn. The `interrupted` result is emitted even if evaluation hadn't started. In that case `outcome_evaluation_start_id` is an empty string, so check it before using it as a lookup key.

Managed Agents (beta) has one exception. An interrupt sent while the session is paused at its budget is accepted and ignored, which leaves the outcome active.